The install scope check is a step in the law-student `cold-start-interview` skill from Anthropic's claude-for-legal repository. If the working directory is inside a project rather than the user's home directory, the skill warns once that the plugin may be project-scoped and able to read only files in that directory. The user is asked either to continue, which means moving files into the folder, or to pause and reinstall user-scoped per QUICKSTART.md. When the working directory is the home directory, the check is skipped silently.